The buttons "Fix with Claude" and "Ask Claude," when one of them appears on a widget's page, are the second step for a particular problem with Claude-made Android home screen widgets. The first step is simply a tap on the widget's message, and the page is needed only when the message doesn't clear. This two-step routine answers the "Couldn't update" notice in Claude for Android, where these widgets are in beta for Pro, Max, and Ultra.